**`org:admin` access token for the Claude Admin API: which header, and who's allowed to get one?**

Send it in the `authorization: Bearer` header. That is the one header for this credential, whereas a Console Admin API key, a personal key, or a service account key can travel in either `x-api-key` or `authorization: Bearer`.

As for who: a user must have the admin role to obtain an access token with the `org:admin` scope. In a Claude Console organization, admin is the role that can manage users in addition to everything the other roles can do. If you call the Admin API through the SDK's default client, it reads the access token from the `ANTHROPIC_AUTH_TOKEN` environment variable.